**Q: Is "on the request that triggers compaction" the same as "right after compaction" when I switch effort and add a tool? Feels like hair-splitting.**

That one-request difference showed up in cache reads. Both changes break the prompt cache, and Anthropic's August 2026 triage-agent test on Claude Sonnet 5 (5-minute cache) varied when they happened relative to the first compaction, the step that summarizes a long context.

Made on the first request after compaction, the changes left cache reads at 91% of prompt tokens, matching sessions with no changes. Made on the request that triggered compaction, reads were 86%, close to the 85% seen with the changes made mid-session. On the triggering request, the summarization pass wrote the 81,000-token context to the cache instead of reading it.